**What does "Last check couldn't start" mean on the risk detection page? Self-hosted Managed Agents.**

Something in the server's setup stopped the check. One example is having `inference.provider` set to `gateway`. The server log records the reason, so look there, and compare your setup with the availability details for risk detection.

The same problem can appear under a different label. When an earlier check has completed, the page shows **Failed** instead of "Last check couldn't start". In that case, read the tooltip on the **Failed** label. If it says that the server's setup stopped the check, go to the server log for the reason.